**Is `sudo rm -r data` fine for cleaning up a removed Claude Enterprise MCP tunnel host?**

Spell out the full path, which protects other directories that are also called `data`:

```bash
sudo rm -r /path/to/mcp-tunnel/data
```

On Docker Compose this is how you delete the credentials of the removed install, and the purpose is to keep a new install from using its certificate authority (CA) again. Do it on the departing install and nowhere else. If you moved the CA to an added host because the first host was leaving, verify that the CA is on the new first host before you delete anything. Backups follow a separate condition: delete any backup of these credentials once no install uses the CA.